**Deploying without a profile, and what a remaining profile can do**

Organizations that want to run Claude Desktop on third-party (3P) without building a mobile device management (MDM) profile can use the Enterprise Admin Console, which requires none. Two behaviors may still trace back to a profile in such a deployment: a setting being decided on the device, and a device staying off the console. Both are things an MDM profile on the device is able to do even when the organization has adopted the Enterprise Admin Console.